**Connectors in Claude Cowork**

A connector links Claude to an outside tool so that Claude can work directly with that system. Each tool that Claude should use needs its own connector added. For a design doc in Claude Cowork, for example, that can mean connectors for Confluence, GitHub and, optionally, Notion. The user controls the permissions and access that Claude gets.